Late at night an operator unblocks a stuck agent by editing its sandbox's network rules by hand, assuming the signed limit will catch any mistake.

It will not catch it immediately. In the openshell-policy quickstart (anthropics/claude-quickstarts), that limit, the ceiling, binds the `agentpolicy` tool and not the NVIDIA OpenShell gateway. A rule approved there with `openshell rule approve` or written with `openshell policy update` is live at once, with no proof. An approved proposal is recorded as a grant; a policy update is not recorded at all.

Either is checked only at the session's next work item. A sandbox outside the ceiling is replaced. One the prover cannot decide gets no worker until a person removes the rule or deletes the sandbox.

The advice is to approve only what the ledger shows proved inside (`recommend_approve`) and reject the rest with a reason the agent can act on.